Every Monday, an engineer supporting food-delivery couriers exports pairs of Claude API requests and runs a text comparison, hunting for whatever keeps the long policy prompt from being reused. The chore takes hours and misses things.

For Claude prompt caching, cache diagnostics does that job. It has the API compare consecutive requests and report where the prompt prefix diverged, which automatically handles many of the manual troubleshooting steps.

Measurement should continue alongside it. Analyze cache hit rates regularly and adjust the caching strategy as needed. The `usage` object in each response supplies the numbers: `cache_read_input_tokens` counts tokens retrieved from the cache, `cache_creation_input_tokens` counts tokens written to a new entry, and `input_tokens` counts those after the last cache breakpoint. When reads fall and writes rise, cache diagnostics can show which part of the prompt changed.